The latest assistant message is the reply in which Claude made its tool call, and it may include `thinking` or `redacted_thinking` blocks beside the `tool_use` block. Continuing on the Claude API takes two steps. First, send that entire message back unchanged. Second, append the `tool_result` carrying the tool's output after it. Following this sequence fixes the 400 `invalid_request_error` that reports "blocks in the latest assistant message cannot be modified".